Developers who need full control over the Zoom Realtime Media Streams (RTMS) protocol are told to start with the Manual WebSocket guide, which implements the raw protocol without an SDK. Those who want meeting transcripts by the fastest route are sent to the SDK Quickstart instead, which uses `@zoom/rtms`. Of these two approaches, the SDK is the one marked as recommended by zoom-rtms, the RTMS reference skill in the partner-built Zoom plugin of anthropics/knowledge-work-plugins.